**A rule that Claude should see each session in Slack**

A support team wants Claude to read "Mention the ticket number first" whenever a session runs in its channel. An organization owner can type it under **Channel instructions** in claude.ai, taking care not to confuse that with plain **Instructions**, which belongs to a Bundle and isn't among the six settings. White space at either end is trimmed, and at most 8,192 characters may remain. In the Claude Tag API (beta, for Claude Enterprise organizations), the field is `instructions`; C# and Go capitalize it as `Instructions`.